**Q: Checking my understanding: with NVIDIA OpenShell as the self-hosted sandbox for Claude Managed Agents, my network policy has no say over the agent's web searches or MCP servers?**

Correct. The tools `web_fetch` and `web_search`, along with MCP servers, run on Anthropic's side. They never pass through the sandbox on your machine, so `policy.yaml`, the file OpenShell enforces, does not govern them. The policy covers the sandbox and nothing beyond it.

The OpenShell quickstart in `anthropics/claude-quickstarts` deals with this in the agent's definition. Its agent file, `agents/openshell-demo.md`, turns the two web tools off for exactly that reason.